**How acceptance, denial and finished publication are logged**

Three events in the life of an organization library submission share one activity type in Anthropic's Compliance API: a member's skill or plugin is accepted, it is denied, or an accepted one finishes publishing. The record states the exact version judged in `source_plugin_version_id` and the outcome in `decision` ("accepted", "denied" or "unspecified"). An accepted item's marketplace is in `destination_marketplace_id`, which a denial leaves empty. `GET /v1/compliance/activities` returns these records under the type `org_library_submission_resolved`.